Renata runs technology planning at a regional insurer whose policy system still runs on COBOL, a programming language found in many legacy systems. Her board has asked how other large companies are using AI agents to speed up this kind of overhaul, and she wants something she can watch on her own schedule before the next meeting.

Anthropic and Deloitte offer an on-demand webinar on that question, titled "Transform Legacy Systems into Strategic Assets: Code Modernization with AI." Its subject is how leading enterprises are using agentic AI to accelerate modernization initiatives. The range it names runs from legacy COBOL migrations, which match Renata's case, to microservices transformations, where an application is reorganized into smaller separate services. The featured speakers come from Deloitte Consulting LLP and from Anthropic. Because the webinar is on demand, Renata can view it without waiting for a scheduled date.